A theater box office wants staff sign-off whenever its agent issues a refund in the ticketing program. The developer's plan is an approval hook that fires when Claude presses a button labeled "Refund."

The hook exists: in the beta computer toolset of the Claude Python and TypeScript SDKs, a `confirm` callable approves or refuses calls, and it is the way to gate actions with real effects. It can't match on the label, though, because `confirm` receives the tool and its input, not the screen. A purchase or a sent message arrives as an ordinary `left_click`, `type`, or `key` call, and a refund is no different.

The developer therefore picks the tools needing approval from the applications Claude can reach on that desktop. Since the ticketing program can move money through a click or a keystroke, `confirm` should ask a staff member about both click tools and keyboard tools.